Omar parked his exported zip on the department's file share, then browsed to it from his new Windows desktop by its network path. The app answered: **Couldn’t read that file. Choose a different zip.**

On Windows, Claude Desktop on third-party (3P) can show this import error when the file was chosen from a network path such as `\\server\share`. Omar has two fixes. He can copy the zip to a local folder on the new device and choose it there, or he can choose it from a mapped network drive such as `Z:\`.

If the message appears in any other situation, for example when the file was already in a local folder, he copies the file from the old device again or runs a new export.